How-to, troubleshooting, FAQ, known issue, and reference are the five article types from which one is chosen before a knowledge base draft begins. Alongside that choice come four other questions: what the problem was, what solved it, who it affects (user type, plan level, or configuration), and how common it is (one-off or recurring). Answering all of these is what Anthropic's customer-support plugin asks of Claude in the first step of its `/kb-article` skill.